`query()` in the Python Claude Agent SDK can run a clarifying-questions session with an async generator as `prompt` and `ClaudeAgentOptions(can_use_tool=can_use_tool)`, where `can_use_tool` is the app's callback. The generator yields a user message, and the loop prints `message.result` once a `ResultMessage` has `subtype == "success"`. Before SDK 0.2.140, a `PreToolUse` hook returning `{"continue_": True}` must be registered too, to keep the input stream open for the callback.

```python
async def prompt_stream():
    yield {
        "type": "user",
        "message": {"role": "user", "content": "Help me decide on the tech stack for a new mobile app"},
    }


async def main():
    async for message in query(
        prompt=prompt_stream(),
        options=ClaudeAgentOptions(can_use_tool=can_use_tool),
    ):
        if isinstance(message, ResultMessage) and message.subtype == "success":
            print(message.result)
```